While debugging, a release manager ran `gh auth login` on the machine that hosts his team's runner, and he also left a `GH_TOKEN` in the runner's environment. The machine serves a Claude Code self-hosted environment, a public beta on Team and Enterprise plans that runs cloud sessions inside a company's network.

Both need to be moved out of reach. Claude can use any GitHub credential a session can read, with whatever access it grants. The host's broadly scoped credentials, such as a personal access token, the token `gh auth login` saves, or a `GH_TOKEN`, must stay out of anything a session can read.

With Anthropic-managed git, such a credential lets Claude reach GitHub directly instead of through Anthropic-managed git. Without Anthropic-managed git, a clone credential can remain in the image only if it is tightly scoped.